AI Adoption is a plugin listed in the Claude marketplace at claude.com/marketplace/plugins/ai-adoption. It bundles two skills, both meant for working with a user's Claude history. The first is called token-doctor and diagnoses where spend in Claude Code and Cowork goes. The second, task-profile, turns the same sessions into a structured profile of the tasks a person does with AI.